Stuck media state in a Zoom Video SDK Unity app points in one of two directions. The event listeners may have been bound wrongly or in the wrong order, or there may be a problem with a permission or a device. This pairing of symptom and causes is the second branch of the fast decision tree in the Video SDK Unity 5-Minute Preflight Runbook, which the partner-built Zoom plugin for Claude includes.